**A mistyped branch name shows up in the report, not the status code**

Suppose a pipeline validates a plugin marketplace repository through the Claude Enterprise Plugins API and names a branch that the repository lacks. The HTTP request still succeeds, so the pipeline has to read the report, where `valid` is `false` and `manifest_error` explains the missing branch. A `400` arrives only for a badly formed value: an empty string, more than 255 characters, a `..` sequence, or a character other than ASCII letters, digits, `.`, `_`, `-`, `+` and `/`. The field concerned is `ref` on the `validate_repository` endpoint.